**One request instead of two when retrieval is already done**

A tool-based retrieval flow in the Claude Messages API takes a first call that produces a `tool_use` block and a second call that sends the results back in a `tool_result`. If your server has the passages before it contacts the model, the loop is unnecessary. Put the passages in the user turn beside the question, turn citations on, and one call to `claude-sonnet-5-6` yields an attributed answer. This approach is called providing `search_result` blocks as top-level content. It is unavailable in Managed Agents, where those blocks must arrive inside a tool result.